**We author Claude Tag Bundle instructions on Windows, with CRLF endings and tab indents. Will the API choke on those control codes?**

Those are fine. Tabs, line feeds and carriage returns are all allowed in a Bundle's instructions, and the Claude Tag API (beta, Claude Enterprise organizations only) doesn't count them as hidden.

Update Bundle does return `400` for hidden characters, such as other control characters, directional formatting characters, or runs of invisible characters. If a file fails while it's within the limit of 10,000 UTF-8 bytes and has visible text, look for those.

One exception applies: when the text in `instructions` is identical to what the Bundle already stores, the API skips the hidden-character check. Sending stored text back unchanged won't trigger that error, but an edited version gets checked.